A requirement like "prevent recording/screen capture" should not be regarded as something the Zoom Meeting SDK's user interface can solve on its own. If a person asks to have SDK controls removed and the motive turns out to be compliance or policy, the request is to be treated as beyond what SDK UI changes alone can deliver. This guidance comes from "Web Component View: UI Customization and Limitations", one of the meeting-sdk web references in the partner-built Zoom plugin for Claude.